After a worker restart, Leila's order-processing agent picked up a paused turn in a fresh process, and a refund function ran a second time. She uses the Anthropic Python SDK's tool runner (`client.beta.messages.tool_runner()`) with `stream=True`, `run_tools_eagerly=True` and the beta `resumption` feature, in which a token continues a turn.

When a `resumption` token continues a turn that has tool calls waiting, the eager behavior is suspended for that reply. The waiting calls are held, and no call of the reply runs until her loop body ends. After that the held calls run, even if an earlier runner already ran them, which is how the refund was repeated. The loop body is her window to act: once the stream ends, `runner.deferred_tool_calls` lists the held calls, and she can compare them with her own record of finished refunds.